**Q: What does `cannot_sign_out_managed_member` mean, and how do I find out which credential would work?**

This error comes from Sign Out User (`POST /v1/organizations/users/{user_id}/sign_out`) in the Claude platform's beta organization Users API, with HTTP status 403. It means the member has the `managed` role and the API key or token you used cannot sign them out.

To find a credential that can, read the error message itself, which says which keys and tokens are able to sign that member out. The refusal concerns the key or token in this request, unlike `cannot_sign_out_primary_owner`, where no API key or token can do it. The `details` object is a `BetaCannotSignOutManagedMemberErrorDetails` containing `error_code: "cannot_sign_out_managed_member"`.